**What an MCP Maintainer needs in order to join project-wide leadership**

Six months or more as a Maintainer of the Model Context Protocol (MCP) project, or equivalent standing, is the time requirement for the next role up. Time alone is insufficient, since the person must also have shown judgment on project-wide decisions and be trusted across organizations. Lead Maintainers, who hold MCP's founding role, either appoint the person directly or approve a nomination made by a majority of the role's current holders, and they handle removals too. The role, offered by invitation, is Core Maintainer.